Leila, a freelance developer, has two setup tickets from the same client. One asks how users will sign in and grant her app access to Zoom. The other asks how Claude itself could work with Zoom through a connector.

Two different entry skills in the Zoom Plugin (anthropics/knowledge-work-plugins, `partner-built/zoom-plugin`) address these tickets. For the sign-in ticket, `skills/setup-zoom-oauth/SKILL.md` chooses the auth model and the redirect flow; the README lists it as the `/setup-zoom-oauth` workflow and adds scopes to what it chooses. For the connector ticket, `skills/setup-zoom-mcp/SKILL.md` plans a Zoom MCP workflow for Claude. The plugin's bundled Zoom MCP server definition is in `.mcp.json`, and the README says to export bearer tokens, such as `ZOOM_MCP_ACCESS_TOKEN`, before using the bundled servers.